An ID starting with `env_` is what a newly created Claude Managed Agents environment (beta) carries, and Java code reads it from the object that `client.beta().environments().create` returns, using `environment.id()`. Building that create request takes three Anthropic Java SDK classes, namely `BetaLimitedNetworkParams`, `BetaCloudConfigParams` and `EnvironmentCreateParams`. All of them are imported from one package, `com.anthropic.models.beta.environments`.

```java
System.out.println("Environment ID: " + environment.id()); // env_...
```